**Should I put everything Claude might ever need into a skill's SKILL.md? More detail seems safer to me.**

Anthropic's guide "How to create Skills," published November 19, 2025, advises against it. Under the heading of appropriate file sizes, it tells skill authors to avoid bloating the context window with unnecessary content. The test it offers is to look at each piece of information and consider whether it needs to be loaded every time or only conditionally. Content that is needed only for some tasks can sit in separate files that `SKILL.md`, the skill's main file, refers to, so that Claude reads just the file relevant to the user's task.